**Whether a fallback attempt keeps the request's token budget**

A server-side fallback attempt in the Claude Messages API ends up with no task budget in three cases: the request never set one, the substitute model does not accept it, or the entry passes `null`. If the entry simply omits the field, the request's budget carries over as long as the model accepts one of that size. This inheritance applies under the `server-side-fallback-2026-07-01` beta header to `task_budget` in a `fallbacks` entry's `output_config`. The entry below inherits where it can.

```json
{
  "output_config": {"task_budget": {"type": "tokens", "total": 50000}},
  "fallbacks": [{"model": "<substitute model>"}]
}
```